**Quick one on Claude Managed Agents: system prompt and tool list, agent or session?**

Agent. In Claude Managed Agents (beta), `model`, `system`, and `tools` all live on the agent, and none of the three ever goes on a session. An agent is the persistent configuration, while a session is what you start for each run.

The mandatory flow is written as Agent (once) → Session (every run). You create each agent a single time, keep its ID, and refer to it by that ID afterward. Each run starts a new session, not a new agent. To have this explained and scaffolded in your language, run `/claude-api managed-agents-onboard` in Claude Code.